`AnthropicBedrock` in the v1 TypeScript platform SDKs for Claude stores its key in `client.apiKey`, whereas v0 stored it in `client.authToken`. On the Bedrock and AWS clients, `apiKey: null` now clears the key, and the client signs requests with AWS credentials. These two clients, the Foundry client and `AnthropicVertex` also reject any credential option that they don't authenticate with by throwing an `AnthropicError`, a check that `AnthropicGoogleCloud` already had.